**Test plan: a multi-language upload gateway for Claude Managed Agents**

*Scope.* The gateway accepts customer files, uploads them through the Files API and mounts them in a session's sandbox, where the agent reads them. It targets Claude Managed Agents on the Claude API, in beta under the header `managed-agents-2026-04-01`. Amazon Bedrock is out of scope, since its sessions get files without the Files API. The gateway has Python, Java and C# clients.

*Test 1: structured data is forwarded unconverted.* The fixtures are `orders.csv`, `orders.json`, `orders.xml` and `orders.yaml`. CSV, JSON, XML and YAML are all data formats the agent can work with, so the gateway must not convert one into another before upload.

*Test 2: binary input is not rejected.* The fixture is `sensor.bin`. Mounted files are not limited to text or to a fixed list of extensions. The agent can work with any file type and handles binaries with appropriate tools. The test fails if the gateway refuses the file because of its extension.

*Test 3: each client spells the mount location for its own SDK.* The Python client must produce an entry of this shape, where `file` is the upload result:

```python
{"type": "file", "file_id": file.id, "mount_path": "/orders.yaml"}
```

`mount_path` is the default spelling. The Java client must set `mountPath`, and the C# client must set `MountPath`. If PHP and Go clients join later, PHP will follow Java with `mountPath` and Go will follow C# with `MountPath`. Every client passes when the file is readable at `/mnt/session/uploads/orders.yaml`.

*Test 4: the file count is capped.* A request with 501 files must be stopped by the gateway, because a session supports at most 500.